**Several quiet seconds in a stream, then a `thinking` block**

A stream from Claude Sonnet 5.6 may pause for several seconds and then open a block that starts out empty:

```sse
event: content_block_start
data: {"type":"content_block_start","index":1,"content_block":{"type":"thinking","thinking":"","signature":""}}
```

The pause is expected. Under `display: "updates"` with the `thinking-display-updates-2026-08-18` beta, the first `thinking_delta` with text identifies the block as a progress update, Claude's note between tool calls in the Claude API. Its `signature_delta` follows the text deltas, and only afterwards does the tool call's block begin.